The inventory-planner skill, from Anthropic's small-business plugin, requires each line of its buy list to carry the numbers behind the recommendation. Those numbers are velocity (units sold per day), days of cover, lead time, quantity and cost. The skill gives its reason directly: "An owner who can see the reasoning approves in a minute; one who cannot rebuilds the whole thing by hand."